**Claude Fable 5.1 in Claude Code**

Claude Fable 5.1, model ID `claude-fable-5-1`, was added in Claude Code 2.1.257 (September 1, 2026) and became the default Fable model. It came with a 1M context window and a price of $10/$50 per Mtok (million tokens). Cache reads cost $0.25/Mtok, a figure specific to this model. Claude apps gateway sessions were an exception: there `fable` and `best` kept resolving to Fable 5 for the time being, because gateways not yet configured for Fable 5.1 reject it. A gateway user who wanted the newer model picked Fable 5.1 in `/model`.